**Is the Claude Opus 4.5 retirement date the same on every cloud?**

*New to this. We use Claude Opus 4.5 through AWS in one team and Google Cloud in another. Does January 22, 2027 apply to both?*

It depends on who operates the platform, since each of those clouds has two offerings.

January 22, 2027 is the retirement date for Claude Opus 4.5 (`claude-opus-4-5-20251101`) on these Anthropic-operated platforms:

- the Claude API
- Claude Platform on AWS
- Claude Models on Google Cloud (Anthropic managed)

Amazon Bedrock and Claude Models on Google Cloud (Google managed) are partner-operated. They set their own retirement dates, so the schedule for Claude Opus 4.5 can differ there. Find out which offering each team actually uses, and for a partner-operated one, check that platform's model table.